**Our request logs show paths containing `x001/234` and `.p/` when we sync the Access Transparency log. Is my client mangling URLs?**

Those paths are expected. Tile addressing in the transparency log (beta, Compliance API) follows the C2SP tlog-tiles specification exactly. At `GET /v1/compliance/transparency_log/tile/{level}/{index}`, the `{level}` and `{index}` segments use that standard's path grammar. The `x001/234` form is how an index is written for large trees, and the suffix `.p/{width}` requests a partial tile, one that has not filled yet. Entry bundles under `tile/entries/{index}` are addressed the same way.

A mangled URL shows up in the status code: a malformed `level`, `index`, or partial-tile width returns `400`.